**What can stay unchanged, and what cloud users check first**

Not every part of a request needs rework when leaving Claude Opus 5.5. Whatever an application sends to configure thinking, set effort, or control tool choice is also accepted by Claude Opus 5.6, which targets knowledge work and agentic coding that runs for a long time. Teams that reach Claude through a cloud platform have a task that comes before any code update: confirming the model ID and setup that their platform uses for Claude Opus 5.6.